**`ui.domain` and the sandbox host**

`ui.domain` is a setting on an MCP App view's `ui://` resource that affects which host serves the view in Claude. A connector's views load from the connector's own sandbox host, a subdomain of `claudemcpcontent.com` such as `c3d80a4ed901ee05b21755a88273b4a4.claudemcpcontent.com`. When `ui.domain` is unset, each conversation has a different host. When it is set, conversations can share one host, but developers shouldn't depend on that sharing in every conversation.